**Our build packs `SKILL.md` at the top level of the upload, with no enclosing directory. Will the Claude Skills API accept that, and do the files end up somewhere different?**

It depends on whether you send the `skills-2025-10-02` beta header. Without the header, `SKILL.md` may sit at the root of the upload, so your layout is valid. With it, the files must be inside a top-level directory whose name matches the Agent Skill's `name`, meaning a Skill named `sales-report` needs a `sales-report` directory around them.

The stored paths are the same either way, so choosing the flat layout or the enclosing directory doesn't change where the files are kept.